**Local Microsoft 365 connector: data path**

The local Microsoft 365 connector is built into Claude Desktop for deployments on third-party inference and runs on each user's device. It calls Microsoft 365 directly, so Microsoft 365 traffic stays between the device and Microsoft. No Microsoft 365 data or tokens pass through Anthropic's infrastructure. One caveat remains: anything Claude reads through the connector becomes part of the conversation, which is sent to the organization's inference provider.